A logistics company wants an agent to run route-planning scripts on its own servers. The team has created an environment, but their worker process has nothing to log in with, and they are unsure which credential lets it pick up jobs.

In Claude Managed Agents (beta), a self-hosted environment (`config.type: "self_hosted"`) runs tools on your infrastructure, while a worker long-polls Anthropic's work queue. The credential for that worker is the environment key. It has the format `sk-ant-oat01-...`, and its scope is the work queue of one environment.

To get it, open the environment's page in the Console and choose "Generate environment key". Supply the value to the worker as `ANTHROPIC_ENVIRONMENT_KEY`. Console-generated keys do not work on Claude Platform on AWS or on Claude Models on Google Cloud (Anthropic managed), where workers authenticate with those clouds' credentials.